The supported-model list for Claude Managed Agents (beta) sessions spans five families:

- Fable: `claude-fable-5-2`, `claude-fable-5-1`, `claude-fable-5`
- Mythos: `claude-mythos-5-2`, `claude-mythos-5-1`, `claude-mythos-5`, `claude-mythos-preview`
- Opus: `claude-opus-5-6`, `claude-opus-5-5`, `claude-opus-5`, `claude-opus-4-8`, `claude-opus-4-7`, `claude-opus-4-6`, `claude-opus-4-5-20251101`
- Sonnet: `claude-sonnet-5-6`, `claude-sonnet-5-5`, `claude-sonnet-5`, `claude-sonnet-4-6`
- Haiku: `claude-haiku-5-5`, `claude-haiku-4-5-20251001`

A session is an instance of an agent within an environment.